An application that runs long sessions in Claude Managed Agents may want to hear about big state changes without asking the API over and over. Subscribing to webhooks, a beta feature, meets that need. Moment-to-moment interaction with a session still mostly travels over the SSE (server-sent events) stream, while the webhook subscription covers major events, for example a session reaching its budget.